**Q: Two commands were waiting for approval, I sent a confirmation for each, and the second failed with "no non-archived thread is waiting on tool_use_id". What happened?**

The two sends probably raced. When several tools block a Claude Managed Agents session at once, their `user.tool_confirmation` events should go in one `events.send`. A second, racing send can be rejected with:

```
400 no non-archived thread is waiting on tool_use_id
```

The assistant-ui quickstart in anthropics/claude-quickstarts avoids this by having its controller debounce approval clicks into a single batch. To recover once you have hit the 400, refetch the latest `requires_action`, the stop reason whose `event_ids` list what the session is waiting on, and answer only the ids that are still listed.